**Condition labels in the conditional details pattern**

Condition labels are the mechanism behind "conditional details", a pattern for Agent Skills. Basic content is written directly in `SKILL.md`, the Skill's main file, while each advanced topic gets a bold label naming the case in which it applies, followed by a link:

```markdown
**For tracked changes**: See [REDLINING.md](REDLINING.md)
**For OOXML details**: See [OOXML.md](OOXML.md)
```

Claude opens `REDLINING.md` or `OOXML.md` only when the user needs that feature. A request that the basic content already covers leaves both files unread.